# Choosing a Claude Code dynamic workflow shape

A dynamic workflow in Claude Code is a JavaScript script that coordinates many subagents while your session stays responsive. It is available on all paid plans, with Anthropic API access, and on Amazon Bedrock, Google Cloud's Agent Platform, and Microsoft Foundry. Pro users turn it on from the Dynamic workflows row in `/config`.

**First test: is the job big enough?** A workflow fits best when the task exceeds what one agent can hold in context, or when one step must repeat across many items. You describe the job in a prompt, and Claude writes and runs the script.

**Checking many files for one kind of problem?** Give each file its own agent, then collect and verify the findings:

```text
use a workflow to audit every route handler under src/routes/ for missing authentication checks, and adversarially verify each finding before reporting it
```

**Changing many files at once?** Have the workflow discover the files, transform each in an isolated copy so edits don't conflict, and verify each result:

```text
use a workflow to migrate every component under src/components/ from JavaScript to TypeScript, working on each file in its own isolated copy
```

**Wanting one verdict on a pull request?** Run a reviewer per changed file, and hand all the findings to one agent that ranks and deduplicates them:

```text
use a workflow to review every file changed in this PR for correctness issues, then merge the per-file findings into one ranked summary
```

**Answering a question from many sources?** Fan out readers across changelogs, issues, and docs, then synthesize. The bundled `/deep-research` workflow already does this. You can also describe a narrower version, such as comparing how three competitors handle rate limiting by reading their public docs and recent changelog entries in parallel.